Adding `workspace_id` to a `provider "anthropic"` block makes the Anthropic Terraform provider stop when its Claude API credential acts in some other workspace. Include it in the second of two configurations, the one managing Managed Agents resources in a workspace that the first configuration created. One exception changes its role: for a personal or service account key scoped to the organization, the argument determines the workspace in place of the credential.